**Anatomy of a `github_access_changes` item**

`github_access_changes`, on Claude Tag's `ccr_agent_proxy_profile_updated` Activity Feed event for a Bundle, has one item per GitHub organization whose access changed. Write access changes come as names in `repos_added` and `repos_removed` and as GitHub IDs in `repo_ids_added` and `repo_ids_removed`. Read-only changes come as GitHub IDs in `read_only_repo_ids_added` and `read_only_repo_ids_removed`. Names can be stale, so depend on the IDs. A long list that was cut sets `repos_truncated` (write access) or `read_only_repo_ids_truncated` (read-only) to `true`. The Claude Tag API is a beta for Claude Enterprise organizations only.